Claude's side panel, which sits next to the conversation, and full screen, which fills the chat area, are different places on the web and in Claude Desktop. An MCP App view (a rendered instance of the app's UI) still sees the same mode value, `fullscreen`, in each of them. Reading the current mode therefore doesn't reveal which of the two holds the view. The value comes from the `displayMode` field of the host context, which the MCP Apps SDK returns from `getHostContext()` on the view's `App` instance, as in this TypeScript:

```ts
const context = app.getHostContext();
console.log(context?.displayMode); // "fullscreen" in either place
```